**Code review question: why does our C# detach call pass `efs-2026-10-01` when the register call doesn't? Can I remove it?**

Leave it in. The Anthropic SDKs, C# included, treat these two kinds of request differently for Enterprise Frontier Safeguards (in beta). On External Storage requests, which work with Anthropic's record of your bucket, the SDK sends `anthropic-beta: efs-2026-10-01` for you, so registration needs nothing extra. Workspace requests that set `inference_data_privacy`, such as attaching or detaching a bucket, don't get that header automatically, and you pass `efs-2026-10-01` to the SDK yourself. Your credential and the `anthropic-version` header are sent by the SDK without any code from you.